A new hire at a consulting firm inherits an old script that pulls data from Zoom. It signs its own token with an API secret, and he asks whether he should keep building on that approach.

He should not, according to the authentication guide of the partner-built Zoom plugin in Anthropic's knowledge-work-plugins repository. A self-signed token of this kind is a JWT, and the guide states that JWT apps are deprecated and should migrate to Server-to-Server OAuth. That method is the one the guide recommends for backend services that need no user interaction. An app of this type has an Account ID, a Client ID and a Client Secret, and it obtains access tokens lasting 1 hour from `https://zoom.us/oauth/token` with `grant_type=account_credentials`. Zoom's migration guide is at https://developers.zoom.us/docs/internal-apps/jwt-app-migration/.